A systems administrator at a publishing house damaged the enterprise `managed-mcp.json` during a deployment, and Claude Code cannot read it. She wants to know whether employees' plugins can now tamper with the company's tools.

Claude Code's sec-default mod fails closed at `tool.list`, the event whose answer is the tool pool for the model and every agent. Where the server file cannot be read, every `mcp__` tool counts as the organization's, and no addition stands.

Other broken states are handled the same cautious way. If there is no policy to read, if any listing refuses, or if a listing contains an entry that has no name, the organization's listing stands whole.